**The study intervention in a clinical trial protocol**

In the NIH/FDA protocol template included with Anthropic's Clinical Trial Protocol skill (anthropics/healthcare GitHub repository), Section 6 is titled "Study Intervention." Its subsections describe two things: the study intervention, meaning the product being tested for safety and effectiveness, and any control product used in the trial.

The definition covers several kinds of product. A study intervention may be a drug (including a biological product), an imaging intervention, or a device subject to regulation under the Federal Food, Drug, and Cosmetic Act. It is intended for administration to humans or use in humans, and it may or may not have been approved yet by the Food and Drug Administration (FDA). A product that already holds a marketing authorization also qualifies in three situations: when it is used or assembled (formulated or packaged) in a way different from the approved form, when it is used for an unapproved indication, and when it is used to gain further information about an approved use.

Layout rules govern where the text goes. The heading for Section 6 and the heading for Section 6.1, "Study Intervention(s) Administration," both carry the instruction that no text is to be entered there. Content belongs under the relevant subheadings.

Trials that evaluate multiple interventions need extra care in Section 6.1 and in Section 6.2, "Preparation/Handling/Storage/Accountability." Both, along with their subsections, should clearly differentiate each product, and each part should address the placebo or control product. When the control is handled differently from the study intervention, the protocol states separately how each is handled. When the handling is the same, the protocol says so. Any part that is not relevant to the trial is noted as not applicable.